Devendra, a cloud architect at a retailer, sees errors whenever his support bot swaps its tool list mid-conversation on Claude Sonnet 5.5. He proposes opening a new Amazon Bedrock account to avoid them.

Changing providers won't help. The errors come from preserved thinking, which rejects requests whose system prompt, tools, or messages were modified before a thinking block, the encrypted record of Claude's reasoning. Its account rules cover Claude Platform organizations, Amazon Bedrock accounts, Google Cloud Vertex AI projects, and Microsoft Foundry projects alike. On Claude Fable 5.1, Claude Opus 5.5, Claude Sonnet 5.5, and Claude Haiku 5.5, accounts created on or after August 31, 2026 (00:00 UTC) are affected. On Claude Fable 5.2 and Claude Mythos 5.2, all accounts are.

Mid-conversation tool changes (beta) add or remove tools without editing earlier turns. Devendra should check that feature's availability on his cloud platform first.